**Q: Coding agent built on Claude. Plan: feed the transcript to an LLM judge for pass/fail. Good enough?**

No. A judge reading a coding transcript is grading the narration, and the real answer is the state of the environment afterwards. For any agent that acts on an environment, grade that end state.

Run each task in a disposable workspace, then score what the agent left behind with programmatic checks:

- The tests pass.
- The diff applies cleanly.
- The expected files, rows or values are present.
- Nothing off-limits was touched.
- Step counts and tool-call counts stayed within budget.

These checks inspect the result of the work itself, so the score doesn't depend on how the agent described what it did.